A legal operations manager is writing a cheat sheet for colleagues and needs to list the ways their contracts setup can be run again, in whole or in part.

The setup in question is the cold-start-interview skill of the commercial-legal plugin in Anthropic's anthropics/claude-for-legal repository, which interviews a contracts team and writes its practice profile. It is invoked as `/commercial-legal:cold-start-interview` and accepts three flags. `--redo` re-runs it on an already-configured plugin. `--check-integrations` re-probes integrations only. `--side sales|purchasing` re-runs only the playbook section, the part that records the team's contract positions, for one side. The cheat sheet could show these forms:

```
/commercial-legal:cold-start-interview
/commercial-legal:cold-start-interview --redo
/commercial-legal:cold-start-interview --check-integrations
/commercial-legal:cold-start-interview --side purchasing
```

The first form is the plain first run, and each of the others handles one kind of later change.